**Sending a bearer token to a remote MCP server**

A Model Context Protocol (MCP) server reached over HTTP or SSE may expect an `Authorization` value such as a bearer token. With the Python Claude Agent SDK, you read the token from your environment and include it in the entry that also holds `type` and `url`:

```python
import os
from claude_agent_sdk import ClaudeAgentOptions

options = ClaudeAgentOptions(
    mcp_servers={
        "secure-api": {
            "type": "http",
            "url": "https://api.example.com/mcp",
            "headers": {"Authorization": f"Bearer {os.environ['API_TOKEN']}"},
        }
    },
    allowed_tools=["mcp__secure-api__*"],
)
```

The field responsible is `headers`, which has the same name in the TypeScript SDK.